**Finding out how big the rejected request was**

A film-subtitling studio put its prompt-screening server behind a proxy. Some checks now fail before they reach the application code, so the developer has no log line showing what arrived or how large it was.

The Inference hooks settings page in claude.ai, for Claude Enterprise organizations, can fill that gap. Inference hooks send each checked item to your AI security server for a verdict, and an answer with any HTTP status other than 200 appears in **Recent errors** as `DlpWebhookStatusError`. Such an entry can also show two details: the status your server returned and the size of the request body Anthropic sent, such as `HTTP 413` · `1.3 MB`.

An entry like that tells the developer that a 1.3 MB body was refused, so the proxy's body limit is the setting to compare it with. The request content itself is never shown.